**The two documents from `quote-build`**

`quote-build`, a skill in Claude for Manufacturing, assembles two documents for each quote: a customer-facing quote and an internal cost-basis sheet. Labor, burden and margin rates are shown on the internal sheet only. The customer's document contains no hours, ranges, rates, paths or basis labels.